A developer on a hotel booking platform has wrapped each call to Claude in hand-written timing code, so that the guest-messaging feature shows up beside the rest of the Ruby application on the team's monitoring dashboards. Each new call site needs the same wrapper, and colleagues keep forgetting it.

The Anthropic Ruby SDK has OpenTelemetry tracing for this. A span is the trace record of a single operation, and a tracer provider is the OpenTelemetry component that an application registers to produce them. When the application has registered an OpenTelemetry tracer provider, the SDK emits one span for every request that it sends. The condition is the registration, so the developer's step is to register a provider in the booking application. Sending those spans on to an observability platform is covered in the guide Set up OpenTelemetry with the Anthropic SDK.